The head of a research team signs off on spreadsheets that others draft. She wants a quick way to see whether a model's two sides agree in every year without adding up columns herself.

The initiating-coverage skill, in the equity-research plugin of Anthropic's anthropics/financial-services repository, builds that test into the bottom of the balance sheet. Step 6 of Task 2 (Financial Modeling) ends its template with a row labeled `BALANCE CHECK`, which shows `OK` under each year from 2021A to 2029E. The rule is that Total Assets must equal Total Liabilities + Equity for each year, and the skill tells Claude to flag any imbalances in red. That matches the skill's color coding, where red text marks errors or flags that should be resolved. The Step 9 quality check again asks whether the balance sheet balances for all years.